**Creating or checking a samplesheet for an nf-core pipeline**

A user who already has a samplesheet CSV can have it validated for a given pipeline:

```bash
python scripts/generate_samplesheet.py --validate samplesheet.csv <pipeline>
```

A user with only a data directory can have one produced:

```bash
python scripts/generate_samplesheet.py /path/to/data <pipeline> -o samplesheet.csv
```

Generation finds FASTQ/BAM/CRAM files, matches R1 reads with R2 reads, infers metadata about the samples and validates before anything is written. When the pipeline is sarek and tumor/normal status was not detected automatically, the script asks for it. Both commands belong to the `nextflow-development` skill in Anthropic's Bio-Research plugin.